**Which addresses pass the sample allowlist**

`https://www.iana.org` passes, `ABOUT:BLANK` passes, and `https://notexample.com` fails. The last one fails because a subdomain match requires a dot before the allowed name. These results come from `isAllowed()` (`is_allowed()` in Python), a non-production example for the beta browser toolset in the TypeScript SDK that permits `example.com`, `iana.org` and their subdomains over `http` or `https`.

```typescript
const ALLOWED_HOSTS = ["example.com", "iana.org"];
const SCHEME_PREFIX = /^[a-z][a-z0-9+.-]*:/i;

function isAllowed(url: string): boolean {
  if (url.toLowerCase() === "about:blank") {
    return true;
  }
  const withScheme = SCHEME_PREFIX.test(url) ? url : `https://${url}`;
  const parsed = URL.parse(withScheme.replaceAll("\\", "/"));
  const host = parsed?.hostname ?? "";
  const listed = ALLOWED_HOSTS.some((name) => host === name || host.endsWith(`.${name}`));
  return (parsed?.protocol === "http:" || parsed?.protocol === "https:") && listed;
}
```